**`/permissions` and sensitive code**

The `/permissions` command in Claude Code is the way to audit permission settings, and it should be used regularly when the code is sensitive.

```
/permissions
```

The audit is one of several recommended practices. Users should review all suggested changes before approving them and give sensitive repositories project-specific permission settings. Where additional isolation is wanted, the whole Claude Code (local mode) process can be run inside the sandbox runtime or a dev container (development container).